For go-to-market tools, a Claude Tag admin has three connection guides to pick from: Gong, Salesforce and HubSpot. Before following any of them, the admin should plan on a dedicated account for Claude, never a personal login. Everyone in a channel where the connector applies can use the service through Claude, so the reach of that account determines what those channel members can get to.